The `email` claim in the ID token from Sign in with Claude, a beta service, is the value that your app uses to find out whether a new user already has an account. Query your accounts with it, ignoring case. Treat the rows that come back as candidates only: your database might also match addresses that aren't the same, and accepting one could let the user into another person's account. Your own code has to compare each returned address with the claim before the account counts as a match.